Every test came back green at the shallowest reasoning setting, and the developer of a board-game rules assistant is ready to ship it. Her sample consists of questions like "how many cards do I draw?", chosen because their answers were simple to verify.

A sample like that can hide what higher effort is worth. In a Claude API effort sweep, the curve of pass rate and cost across `output_config.effort` levels is flattest on easy tasks. The hard tail of a workload is where a higher setting earns its cost, and her test contained none of it. She should add at least one case she already knows to be difficult, such as the dispute over two expansion cards that trigger simultaneously, and rerun the sweep on the same model. Difficulty alone does not prove high effort is needed; the measured result on that case decides it.